The Anthropic Terraform provider manages an Anthropic organization and its Claude Managed Agents resources as code. Anthropic maintains it, and its files are in the GitHub repository anthropics/terraform-provider-anthropic. A user describes what should exist in a Terraform configuration, for example a workspace, and then runs `terraform init` and `terraform apply`. The provider is in public beta.